To shrink its bill, a secondhand comic-book marketplace has been trimming words from the prompt that writes condition summaries, and each trim saves very little. The summaries are published the following morning, yet every one is requested as a live call.

Since no buyer is waiting on the reply, the Message Batches API offers a larger saving. It processes Messages requests asynchronously, and all usage is charged at 50 percent of the standard API prices. Each model has one rate for batch input and another for batch output, stated in dollars per MTok, meaning per million tokens. Claude Sonnet 5.6, for instance, costs $1 / MTok for batch input and $5 / MTok for batch output.

The trade is timing. Most batches finish in less than 1 hour, and a batch expires if processing does not complete within 24 hours.